A contractor has joined a client's organization for a two-month project. His Claude Code cloud sessions can't reach a host he needs, and he doesn't know whether he can fix that himself or has to ask someone. The answer depends on whether the organization has the unified HIPAA configuration applied, and he can check that on his own.

He opens the environment dialog for **Default**, or for another personal environment (an Anthropic-hosted cloud environment that belongs to one person), and selects **Network access**. The configuration is applied if the dialog shows this message:

```text
Your organization's policy sets which domains cloud sessions can reach.
```

If the message appears, he asks an Owner to allow the domain and tells them which environment his sessions use. Outside that configuration, he can select **Limited** in his own environment and add the host to **Allowed domains**.